Security engineer Ingrid reviews a plan for AI tools at a retail chain. Employees sign in with the company login, but she wants to know at which moment the company's rules get consulted before a tool obtains access to a server.

In SEP-990, a Model Context Protocol (MCP) proposal created on 2025-06-04 and now Final, that moment is a token exchange at the enterprise identity provider (IdP). After login, the MCP client holds a stored ID Token that the IdP issued. The client exchanges this ID Token at the IdP for an ID-JAG, the token it will later present to the MCP authorization server. The IdP evaluates policy first and then responds with the ID-JAG.

This applies to clients that opt in to the profile. Since SEP-990 is preserved as a historical record, Ingrid should take authoritative requirements from the current MCP specification and its changelog.